**Q: When I ask Claude to summarize a chat so I can throw away the history, what should that prompt actually ask for? "Summarize this" feels too thin.**

Ask for a continuation summary, one that lets work resume once the history has been replaced. The `SUMMARY_PROMPT` in the Claude Cookbook's Python chat compaction example (November 2025) requests five parts:

1. **Task Overview**: core request, success criteria, constraints
2. **Current State**: completed work, files, key outputs
3. **Important Discoveries**: decisions, errors, failed approaches
4. **Next Steps**: actions, blockers, priority order
5. **Context to Preserve**: preferences, domain details, promises made

It ends with these instructions:

```text
Be concise but complete—err on the side of including information that would prevent duplicate work or repeated mistakes.
Write in a way that enables immediate resumption of the task.
Wrap your summary in <summary></summary> tags.
```